**Prompt review: two requests to Claude with the BioRender connector**

The BioRender connector opens to Claude a library of professionally designed templates for publications, presentations, research posters, meetings, grant applications, patient material and internal workflows, with visual assets that medical illustrators curate and that are updated regularly. BioRender users pay no setup fee and need no extra license to access it. Two requests show how scientists put it to use.

**Request one, a graphical abstract**

```
I need to create a graphical abstract about CRISPR-Cas9 gene editing in
plant cells. I want to show the Cas9 protein, guide RNA, DNA double-strand
break, and the DNA repair process. Can you find me templates for CRISPR
mechanisms and plant cell structures?
```

The author names the deliverable, lists four elements to depict, and ends with the two template subjects wanted. For journal figures and graphical abstracts, a researcher can also supply the text of the paper's key findings and receive template and icon suggestions for publication visuals.

**Request two, a presentation**

```
I need to explain the experimental workflow for protein crystallization
during a presentation. Can you find templates showing the process,
including protein expression and purification, protein crystallization,
and X-ray diffraction?
```

Here the content is a process, so the presenter lists its stages. Describing a workflow or its steps gets icon and template recommendations, and the approach serves internal lab meetings as well as conference presentations and posters.